**Q: `local_tunnel_client: true` in the MCP tunnel proxy config (Claude Enterprise, Docker Compose). Any side effects?**

Yes. With that setting, the proxy (`mcp-proxy`) refuses unknown keys in `config/mcp-proxy.yaml`, so a misspelled or invented key is rejected. It is part of the reference config, which looks like this:

```yaml
listen_addr: ":8080"
log_level: info
shutdown_timeout: 30s
local_tunnel_client: true
tls:
  cert_file: /data/tls.crt
  key_file: /data/tls.key
routes:
  docs: http://docs-mcp.example.corp:8080
upstream:
  allowed_ips:
    - 10.0.0.0/8
```

The proxy listens on port 8080, logs at `info`, has a 30-second shutdown timeout, and reads its server certificate and key from `/data`. Replace the `docs` route with your own servers, and shrink `allowed_ips` to the narrowest ranges that cover them.